**Q: I expect the alts-brief skill in Claude for Financial Advisors will have me confirm every time it combines two platforms' positions into one row. Is that how it works?**

A: No, a rule settles the clear cases. Two sources' positions are the same fund, and share a row, only when the names match once case, spacing and punctuation are set aside, with the same fund number or series, and the same share class or none stated by either. A pair meeting that test is merged without asking the advisor. The test is strict because a wrong merge puts one fund's figures under another's name. Near-matches, such as Fund V beside Fund VI, stay unresolved and are raised with the advisor. Names that differ beyond near-matches are different funds, and nothing is asked.